A platform engineer works across several Linux distributions and worries that a signing certificate created on one will lack properties it gets on another. He needs one for an Anthropic MCP tunnel.

The `/create-docker-mcp-tunnel` command (mcp-tunnels plugin) generates a self-signed CA, or certificate authority, that the user controls:

```bash
openssl req -x509 -newkey rsa:2048 -nodes \
  -keyout data/ca.key -out data/ca.crt \
  -days 3650 -subj "/CN=mcp-tunnel-ca" \
  -addext "basicConstraints=critical,CA:TRUE" \
  -addext "keyUsage=critical,keyCertSign,cRLSign" \
  -addext "subjectKeyIdentifier=hash"
```

The CA uses an RSA 2048 key, is valid for 3650 days, and has the subject `/CN=mcp-tunnel-ca`. The three explicit `-addext` extensions address his concern: they make the CA satisfy the tunnel's certificate requirements regardless of the defaults in the distro's `openssl.cnf`.